Someone checking whether Claude can reach Google Docs, Google Calendar, RingCentral, Buffer or Calendly will find all five named as supported apps, together with Webflow, Gravity Forms, Wix, Squarespace Forms and Tally. These ten appear under "Also," apart from the categories for CRM, social, messages, finance, files and webhooks, on the Claude marketplace page for the Zapier connector.